**`isDrawn` on the result of `$.theme.set`**

`isDrawn` is the field that tells a Claude Code mod whether its backdrop is drawn. `$.theme.set` (Claude Code v2.1.319 or later) resolves with `isDrawn: true` when an app connected to the session says it draws backdrops. If no such app is connected, `isDrawn` is `false` and `reason` gives the explanation. The Desktop app's Code tab draws backdrops, and the terminal does not.